A greenhouse operator's agent can open and close vents through a function that the developer wrote. A rule is configured on that function, yet the developer's handler fires the vent motor for every request that arrives, without looking at what the rule decided.

In Claude Managed Agents (beta), that function is a custom tool and the rule is its permission policy. A custom tool runs in your application, so the policy limits it only if your code acts on the outcome of each call. The fix belongs in the handler: check the outcome first, and move the vent only when the outcome allows it. The same boundary applies more widely. The Managed Agents security settings do not secure custom tools, your MCP servers, or self-hosted infrastructure, so the greenhouse team has to protect those parts itself.